**Q: I'm getting 100 projects back and we have far more. How do I get the rest?**

One hundred is the default page size of the Claude API's Get Chat Project Usage endpoint (`GET /v1/organizations/analytics/apps/chat/projects`, Claude Enterprise, `read:analytics` key). Set `limit` to anything from 1 to 1000 to change it.

To continue, read `next_page` from the response and send that value as the `page` parameter of the following request. It is an opaque cursor, not a page number, so pass it along unchanged. Stop when `next_page` is null, which means nothing is left.

```bash
curl "https://api.anthropic.com/v1/organizations/analytics/apps/chat/projects?date=2026-03-02&limit=1000&page=$NEXT_PAGE" \
    -H "Authorization: Bearer $ANTHROPIC_API_KEY"
```

`$NEXT_PAGE` holds the previous response's `next_page` value.